**Reading the "is a self-hosted environment" error**

```text
Environment env_... is a self-hosted environment. `resources` are not supported with self-hosted environments.
```

Claude Managed Agents (beta) returns this text with a 400 status when a session targeting a self-hosted environment includes a `file` or `github_repository` resource. The wording mentions `resources` as a whole and never identifies which type triggered it, so inspect the session's resources for those two types yourself. Despite how the message reads, `memory_store` resources remain supported on self-hosted environments.